One workspace in Claude Models on Google Cloud (Anthropic managed) can't be renamed or archived: the one your Anthropic organization received during setup. That workspace is the Default Workspace, and it is the only one that exists until you make more. To add a second workspace, for example one for staging, open the Claude Console and go to **Settings > Workspaces**. Any workspace you create can later get a new name or be archived from that same page.